Inferred vs. Read is the flagging rule in the prospect-intake skill of Anthropic's Claude for Financial Advisors plugin that separates figures read directly off a prospect's file from figures obtained another way. It applies to every figure in all three outputs, not just the internal Analyst Handoff. Any number in the Prospect Summary or the What-to-Expect memo that was computed, assumed, or taken from a prior conversation with the prospect needs the same flag.